**How do I turn `blockReadsOutsideWorkingDirectories` back off? Setting it to false did nothing.**

Changing the value to `false` doesn't help while another file still says `true`, because Claude Code treats `false` as unset and honors a `true` from any settings file. To lift the block, delete `permissions.blockReadsOutsideWorkingDirectories` from each file that contains it. The places to check are `~/.claude/settings.json`, `.claude/settings.json`, `.claude/settings.local.json` and your organization's managed settings. Afterward, restart every Claude Code session that is running. The setting, available from v2.1.257, is what makes Claude's file tools refuse reads outside your working directories.